**Will last month's chats come back after the provider switch?**

Priya runs IT for a logistics firm that is replacing its Claude Desktop third-party (3P) configuration, the mode in which the app uses the organization's own inference provider. Staff keep asking whether the work they did under the old setup will vanish from the sidebar.

Claude Desktop on 3P has an automatic import of earlier third-party sessions. It can copy into a user's history the chats, tasks, and Code sessions that the app stored on that same computer under an earlier third-party configuration.

Whether it runs depends on how Priya manages the deployment. If the organization is managed from the Enterprise Admin Console, the default is on or off according to the inference provider, and she can change it. In any other deployment, the copy runs only if she, as administrator, turns it on.